When `joinSession()` reports success in a Windows app built on the Zoom Video SDK and `onSessionJoin()` still never runs, the app is almost certainly missing its Windows message loop, the code that pulls messages off a thread's queue and dispatches them. The same gap silences other callbacks, including `onUserJoin`. That diagnosis comes from the Zoom plugin for Claude, whose guide `windows-message-loop.md` ranks the absent loop as the #1 cause of callbacks that don't fire.